**Q: You.com results in the Anthropic case study: what numbers?**

Anthropic's customer story on You.com, a platform that uses Claude and other large language models for research and workflow automation, gives three figures for the year before the story was written. Revenue increased by 1000%. The platform hit 1 billion lifetime queries. Users reported a 15% increase in productivity, which the story also expresses as nearly 1 day of work saved per week. The productivity figure is what users themselves reported, and the query figure is a lifetime total that was reached during that year, not a count for the year alone.